A bill can include usage that happened after a spending threshold was passed on Claude Models on Google Cloud (Anthropic managed). The cause is a lag of up to a few hours before recent usage counts, which lets requests keep going through for a while. Those requests are charged. The lag affects both the tier's monthly spend cap and any spend limit set in the Claude Console.